An engineer who just joined a weather-briefing platform for farms has a ticket to sync Anthropic's roster of approved clients and flag each match. She can't find any roster. A teammate recalls Anthropic saying that this platform's clients apply on their own.

That explains it. If Anthropic told a platform on Claude Platform that its customers apply directly for Enterprise Frontier Safeguards (EFS), the platform doesn't get the eligibility list and doesn't mark customers as eligible. The ticket describes work that doesn't exist on this path.

Other duties move to the customer as well. Each customer must hold their own bucket and key, and each customer reviews their own Safety Cases. The engineer closes the sync ticket and uses the onboarding steps for a customer who applies to Anthropic.